**Per item or per page: where an `ant` list path starts**

A path written against the outer page of a Claude API list response won't see that page by default in the `ant` CLI. Each listed item is handed to the path separately, so a bare field name such as `id` refers to a field of one item. To address the page as a whole, add `--format raw`. The flag that carries this path is `--transform`, and its syntax is GJSON.

```sh
# evaluated on each agent (agents are a beta resource)
ant beta:agents list --transform id --format jsonl
```